Friday's Claude Enterprise adoption numbers typically arrive on Saturday by about 13:00–13:30 UTC, so a request made early on Saturday usually finds Thursday, 2 days back, as the latest day. Looking in the other direction, nothing exists before January 1, 2026. This 1-day lag describes the per-day snapshots from the engagement and adoption endpoints of the Claude Enterprise Analytics API: user activity, summaries, projects, skills, and connectors.